**I filtered the Compliance API Activity Feed on `org_security_control_attestation_updated` and `data` came back empty. My request must be broken, surely?**

Not necessarily, because an empty `data` array is a valid response. The Activity Feed holds only the changes made since it began recording Security posture activities for your organization. It stays empty until someone makes or changes an attestation, which is a person's recorded statement about a security control.

To find out whether things work, take three steps:

1. Confirm that your organization has Security posture activities.
2. Have someone attest to a control.
3. Wait a while, then repeat the request.

The wait matters, since these activities can take longer to become queryable than the feed's usual 1-minute indexing lag.